**Non-deterministic instructions in Claude Code**

A non-deterministic instruction in Claude Code is one that the user writes and that Claude, the model, reads. A prompt, `CLAUDE.md` and a skill all belong to this kind. After reading the instruction, the model decides what to do with it. It usually follows what was written, and current Claude models are good at understanding intent without much context, but there is no guarantee of compliance, however strongly the instruction is worded.